**The CEF race condition in Zoom Camera Mode**

The CEF race condition affects Camera Mode of the Zoom Apps SDK Layers API. Camera Mode uses CEF (Chromium Embedded Framework), which takes time to initialize, so draw calls may fail if they come too early. The Zoom plugin's Layers API reference names drawing inside an `onRenderedAppOpened` listener as the best approach. As an alternative it suggests calling `zoomSdk.getRunningContext()` and drawing once `runningContext === 'inCamera'`.

```javascript
zoomSdk.addEventListener('onRenderedAppOpened', async () => {
  await zoomSdk.drawWebView({ x: 0, y: 0, width: 1280, height: 720, zIndex: 2 });
});
```